**Foreground or background: which Claude Code subagents run where**

Whether a subagent ran in the foreground or the background came to depend on who started it. When a subagent made its own Agent call in `claude -p`, the Agent SDK, the desktop app or VS Code, the foreground became the default. When the main conversation started one in the desktop app or VS Code, Claude no longer chose, and it always went to the background, the way the terminal behaved. Both rules came with Claude Code 2.1.302 on October 16, 2026.